A contractor prototyping a parts-lookup assistant for an auto repair chain tries to create a quick scratch workspace on Claude Platform without the chain's encryption key. The request is refused. She wonders whether retrying later will get it through.

The cause here is the chain's **Policy for new workspaces**, an optional organization-wide part of Enterprise Frontier Safeguards (EFS, in beta). The chain's policy requires a customer-managed key, and Anthropic refuses any request to create or change a workspace when that request breaks the policy. Changes count as well as creation.

She has two routes. She can create the workspace with settings that satisfy the policy, selecting the registered key, with the understanding that attaching a key is permanent. Or the policy itself can be changed, under **Organization** on the Claude Console's Data retention page.